An account manager supporting long-term clients has to check four different applications to understand one customer. Her IT team wired all four to the AI assistant separately, and now the model's working space fills up with integration details.

Workato found a pattern for this, described in Anthropic's case study on the company. It builds specialized MCP servers, connections that give Claude access to business data, around a single business function or role. Its Customer Success MCP server is the example: one server that efficiently accesses four linked applications. The case study says this approach maximizes Claude's performance while minimizing token usage, because Claude's context window is no longer overwhelmed by many application-specific integrations. Workato called the method particularly effective and uses it internally, matching the patterns it sees among customers.